Sofia is launching a scheduling product for independent tutors. Each tutor has a personal Zoom account, and her product must act for each one separately, with that tutor's permission.

Zoom User Authorization OAuth, grant type `authorization_code`, is the flow for this. The OAuth flows guide in the Zoom plugin for Claude (anthropics/knowledge-work-plugins) recommends it when building a SaaS app for other Zoom users, when users authorize the app to act on their behalf, and when per-user access control is needed. Sofia's product matches all three.

She needs three credentials: a Client ID, a Client Secret and a Redirect URI. The Redirect URI is the callback address to which Zoom sends the browser after a tutor clicks "Allow", and it must match the marketplace app configuration. Sofia should use the same address in her code as in that configuration.